**Started by one person, finished by another**

Sofia leads a team adding bookkeeping-account linking to an assistant for freelancers. Writing acceptance tests, she wonders what should happen if one person asks to link an account and somebody else finishes the sign-in in a browser.

The linking step uses URL mode elicitation in the Model Context Protocol (MCP), where the server directs the user to an external URL. Her test should expect a refusal. To prevent phishing, the 2026-07-28 MCP specification says the server MUST ensure that the user who started the elicitation request, meaning the end-user accessing the server via the MCP client, is the same user who completes the authorization flow.

No single method is mandated: there are many ways, and the best depends on the implementation. A common non-normative option for a web-accessible server is a page of its own that checks the user's session cookie first.